A privacy officer at a clinic group on Claude Enterprise with the HIPAA configuration is drawing a map of where AI session data lives and who must delete it. She starts out assuming that Anthropic holds all of it.

The location depends on the kind of session. "Local mode" means a session in Claude Code in the terminal, in the Code tab of Claude Desktop, or in Cowork in Claude Desktop.

* **Claude Code (local mode) and Cowork (local mode)** store session data on each developer's computer. Securing and deleting it is the organization's responsibility.
* **Cloud sessions** are stored on Anthropic's servers.
* **Remote Control transcripts** are kept in both places: on Anthropic's servers and on the computer.

Her map therefore has to include every computer where someone runs local sessions or uses Remote Control.